Tomasz volunteers as webmaster for a community choir. The site is plain HTML, with no package manager, and he would like members to join a video rehearsal on one of its pages.

He can load the Zoom Video SDK UI Toolkit, Zoom's pre-built video chat interface, from a CDN (a hosted address that serves the files) in place of an npm install. The Zoom plugin's reference in Anthropic's knowledge-work-plugins repository gives a stylesheet and a script, both under version path 2.3.5 on `source.zoom.us`:

```html
<link rel="stylesheet" href="https://source.zoom.us/uitoolkit/2.3.5/videosdk-zoom-ui-toolkit.css" />
<script src="https://source.zoom.us/uitoolkit/2.3.5/videosdk-zoom-ui-toolkit.min.umd.js"></script>
<script>
  const uitoolkit = window.UIToolkit;
</script>
```

The `link` tag brings in the styles and the first `script` tag brings in the library. Once loaded this way, the toolkit is reached as `window.UIToolkit`, which the last lines assign to a variable named `uitoolkit`.